**Finding a topic when you can't guess the wording**

A property manager needs every passage in a long maintenance agreement about how the deal can end. Searching for "terminate" catches some, but she suspects other clauses say the same thing in different words, and she is running out of synonyms to try.

Semantic navigation in Claude for Word is built for this. The Word add-in, generally available on Pro, Max, Team, and Enterprise plans, finds every provision or passage in the document that touches a specific theme. Claude returns thematic matches, not just keyword hits.

She asks, "Where does this agreement address termination?" and receives a set of results. Clicking any result navigates to the relevant location in the document. The same approach works for other themes, as in "Find every provision touching data retention."